**`stop_reason: budget_reached` arrives thread by thread**

`stop_reason: budget_reached` marks a thread that paused at the session budget in Claude Managed Agents (beta). That budget is a single cap shared by the coordinator's thread and every subagent thread; per-thread caps do not exist. Pausing is independent for each thread as the shared cap is reached, which means a client may find one thread already stopped while another is still finishing the request it had in flight.